**What kinds of things does the Activity Feed actually list?**

*Hi! First week with the Compliance API. We only use Claude Console and API keys, no chat app, so I'm wondering whether the feed will just be empty for us.*

It won't be limited to chat users. Claude Console workloads, along with Claude API workloads authenticated with an API key, expose their administrative and resource events in the Activity Feed.

Think of the feed as a record of who did what and when. It covers authentication, chat creation, file uploads, project changes, administrative actions, and similar resource events. What it leaves out is the conversation itself: the prompt text and model responses inside chats or messages are not captured, so searching the feed for something a user typed finds nothing.